**Q: My team keeps its data in Cloud SQL for MySQL. Is there anything in the Claude marketplace that lets me work with that database?**

Yes. The Claude marketplace lists a plugin named Cloud SQL MySQL, and its purpose is the one you describe. The listing summarizes it in one sentence: "Connect and interact with a Cloud SQL for MySQL database and data." That covers two things, making the connection to a Cloud SQL for MySQL database and then interacting with the database and the data it holds. The plugin's name is slightly shorter than the name of the database it targets, so look for "Cloud SQL MySQL" without the word "for." Its page is at claude.com/marketplace/plugins/cloud-sql-mysql.